**I've written React for years and would rather not hand-code HTML emails. Am I right that the Resend plugin for Claude can help me build templates as React components?**

You are. The Resend plugin in the Claude plugin marketplace has a skill named `react-email`, which is for building HTML email templates with React components. Templates are only part of its scope. The skill also applies when you are adding a visual email editor to an application using the React Email visual editor, and when you are rendering emails to HTML. So writing a template in components and turning it into HTML both fall under `react-email`, as does adding that visual editor to your app.